To get a token count from Go, a developer needs the endpoint POST /v1/messages/count_tokens. The Anthropic Go SDK reaches that endpoint with a method that has its own parameter type, `anthropic.MessageCountTokensParams`, and its own result type, `*anthropic.MessageTokensCount`, which is paired with an `error`. That method is `client.Messages.CountTokens`, called with a context first and the parameters second.

```go
// ctx is a context.Context; params is an anthropic.MessageCountTokensParams
count, err := client.Messages.CountTokens(ctx, params)
```